**Asking Claude to run a project task on your computer**

Once a folder is connected through Remote Control, you still have to tell Claude which task belongs there. In a Claude Code project, a public beta feature where each task gets a thread, plain words are enough: state in your message that this task should run on your computer. A menu option does the same. Open the **+** menu in the project conversation, pick **Work locally** (labeled **Work in a local folder** in the desktop app), and describe the task.